**Timeline: a gap reaches the redraft stage in a practice that uses matter workspaces**

This sequence follows one gap through the regulatory-legal plugin in Anthropic's anthropics/claude-for-legal repository, up to the work of the `/policy-redraft` skill. A matter workspace is a folder that holds the context and outputs of a single matter.

**First, discovery.** Gap-surfacer finds the gap.

**Second, diagnosis.** Policy-diff names what needs to change.

**Third, the matter check.** When policy-redraft takes over, it has Claude look at `## Matter workspaces` in the practice-level CLAUDE.md. In-house users have `Enabled` set to `✗` by default, and for them the check ends here, with practice-level context in use.

**Fourth, choosing a matter.** If workspaces are enabled but no matter is active, Claude puts this question to the user: "Which matter is this for? Run `/regulatory-legal:matter-workspace switch <slug>` or say `practice-level`."

**Fifth, loading context.** Once a matter is active, its `matter.md` is loaded to supply matter-specific context and overrides. The files of any other matter are off limits at this point and throughout the run. The only exception applies when `Cross-matter context` is `on`.

**Sixth, drafting.** Claude produces a marked-up redraft of the affected policy section. The skill describes the redraft as "small, specific, flagged".

**Seventh, saving.** For an active matter, outputs are written to the matter's own folder:

```
~/.claude/plugins/config/claude-for-legal/regulatory-legal/matters/<matter-slug>/
```

**Eighth, review.** The redraft goes to the policy owner as a first draft for review.